**Pickling parsed messages in the Anthropic Python SDK**

Messages returned by `parse()`, the tool runner or a message thread can be pickled, and their `repr()` output no longer contains `[TypeVar]`. Both results date from Anthropic Python SDK 2.17.0, released on 2026-12-03, which stopped handing back a generated subclass called `ParsedMessage[TypeVar]`. Those callers now receive what `stream()` already returned, which is `ParsedMessage` or `ParsedBetaMessage` itself, with text blocks of plain `ParsedTextBlock` or `ParsedBetaTextBlock`.